After twenty minutes of searching package registries, a freelancer has found no Azure-flavored add-on for Anthropic's PHP library. He is adding Claude to a forum for amateur astronomers, and he also keeps small Python and Ruby helper scripts for the same client.

He does not need one. For Claude in Microsoft Foundry, the Python, Ruby, and PHP setups install the general Anthropic SDK package, with no separate Foundry package:

```bash
# PHP
composer require "anthropic-ai/sdk" "guzzlehttp/guzzle:^7"

# Python
pip install -U "anthropic"

# Ruby
bundle add anthropic
```

The PHP command pulls in Guzzle 7 along with the SDK, so he keeps both names on the line. Other languages differ: TypeScript, C#, and Go each install a Foundry-specific package.